At a sawmill, Claude Opus 5.5 enters board lengths into a desktop cut-list program. One morning the click that should open a new order fails, the script presses on, and the lengths overwrite yesterday's order.

Claude often sends several `tool_use` blocks in a single turn when it works through the computer use toolset (`computer_toolset_20260801`) on the Claude API. Such a group is called a batch action, and Claude plans each step in it on the assumption that the steps before it succeeded. Typing makes sense only if the click worked.

The application therefore has three duties. It runs the blocks in the order they appear in the response. It executes nothing more once one fails. It still returns a `tool_result` for every leftover block, with `is_error: true` and the content "Not executed: an earlier computer action in this turn failed." No block is dropped from the reply.